**Q: I'm new to this and confused: barnase has nothing to do with PD-L1, so what is it doing in Binder Gauntlet's PD-L1 control set?**

Barnase is there as half of the "ceiling" control, which is on a different target. The PD-L1 reference panel of the binder-gauntlet skill, in Anthropic's anthropics/life-sciences repository, lists barstar with barnase under the role "ceiling, different target", and both chains come from PDB entry 1BRS, the barnase–barstar complex. The same entry serves twice in the panel. Barstar alone, cut from one barstar chain of 1BRS, is the "folded, unrelated" negative control, while barstar together with barnase is the ceiling. The fetch script saves the entry as `controls/1BRS.cif`.